**A turn ends on a stream idle timeout with no non-streaming retries**

A Claude Code turn behind a Claude apps gateway may stop after long thinking with `API Error: Stream idle timeout - no chunks received`, while the operator sees no requests sent without streaming. The remedy is the same one used when the non-streaming retries do occur, which is a higher `CLAUDE_STREAM_IDLE_TIMEOUT_MS` delivered through a gateway policy. This variant of the failure appears when developers have already set `CLAUDE_CODE_DISABLE_NONSTREAMING_FALLBACK` to `1`.